Making a Claude Enterprise member draw their permissions from the custom roles on their groups means giving them the `managed` role, and that takes two scopes on the Enterprise Admin API key: `write:members` and `write:rbac_groups`. Setting someone to the standard `user` role takes only `write:members`. Both changes go through the same Admin API call, `POST /v1/organizations/users/{user_id}`, written in Python as `client.organization.users.update`:

```python
client = anthropic.Anthropic()

user_id = "user_01AbCdEfGhIjKlMnOpQrSt"
user = client.organization.users.update(user_id, role="managed")
```